Server-side fallback, in beta on the Claude Messages API, has a latency cost. The feature handles a refusal by running the same request on another model inside one API call. When the refusal comes before any output, the time to first byte includes the declined attempt. The app waits through the first model's attempt before the response begins to arrive, so those requests start more slowly than the fallback model's attempt alone would.